**Why a capped session can spend past its cap**

A Claude Managed Agents (beta) session may pause along with every thread in it and still show spend somewhat higher than the configured limit. That happens because in-flight requests are allowed to finish and the tool calls they produce are executed. The control behind this pause is the session budget, which counts spend at public list prices. To give every session launched by a deployment that same limit, set a deployment budget.